# How to vary `tool_choice` during a Claude API conversation that uses prompt caching

Some workflows send one `tool_choice` value for most turns and a different one for a particular step, such as a final turn that files an order. This guide covers what the switch does to the prompt cache and how to prepare for it. The parameter is spelled `toolChoice` in Java and PHP and `ToolChoice` in C# and Go.

**Step 1: Know which level is hit.** The cache is an ordered prefix of `tools`, `system` and `messages`. A changed `tool_choice` invalidates the messages cache, the last of the three.

**Step 2: Find the variation point.** Identify the place in the conversation where the value will change, and consider putting `cache_control` breakpoints before it.

**Step 3: Look for neighboring changes with the same effect.** Two other differences between requests also invalidate the messages cache:

- a changed `disable_parallel_tool_use` value
- a switch in whether images are present, in either direction

If the order-filing workflow keeps `tool_choice` steady but adds the conversation's first photo on turn five, the messages cache is invalidated at that turn all the same.

**Step 4: Keep sending thinking blocks.** On models with preserved thinking, certain edits invalidate the thinking blocks that follow them, and returning those blocks can cause a 400 error. Edits to the tools, the system prompt or an earlier message are in that group. A `tool_choice` change is not: the blocks remain valid, even though the cache is invalidated. A change to the effort level is treated the same way. Cache validity and thinking-block validity are two separate questions, and a cache miss does not imply broken thinking blocks.